Attaching a phone number to an SMS campaign in Zoom Phone is done with `POST /phone/sms_campaigns/{smsCampaignId}/phone_numbers`, operation ID `assignCampaignPhoneNumbers`. Detaching a number requires its ID in the path: `DELETE /phone/sms_campaigns/{smsCampaignId}/phone_numbers/{phoneNumberId}`, known as `unassignCampaignPhoneNumber`. To look at the campaigns themselves, the Zoom Phone API has `GET /phone/sms_campaigns/{smsCampaignId}` for a single one (`GetSMSCampaign`) and `GET /phone/sms_campaigns` for the list, which the Zoom plugin's reference calls `listAccountSMSCampaigns`.